**Porting a Go service to Ruby: where does my HTTP client go?**

*Our Go code passes `option.WithHTTPClient()` to the Anthropic client. I've been hunting for the matching keyword on `Anthropic::Client.new` and can't find one. What am I missing?*

You aren't missing anything. The Anthropic Ruby SDK is the exception: it doesn't let you replace the HTTP client when you create the client, unlike the Python, TypeScript, C#, Go, Java and PHP SDKs. What `Anthropic::Client.new` does take is a `proxy` option. If your Go client existed to run code around requests, such as logging or request annotation, Ruby supports SDK middleware for that: pass `middleware: [first, second]` at client creation, and forward the request inside each one with `call_next.call(request)`.